Three requests arrive in one reply from `claude-opus-5-6` inside a real estate assistant: nearby schools, recent sale prices and commute times. The developer is unsure whether the Claude API expects them to be run in a particular order.

It has no such expectation. With parallel tool use, one assistant turn can contain several `tool_use` blocks, and the API doesn't prescribe an execution order. The developer may run them concurrently, with `Promise.all` or `asyncio.gather`. Running them one by one in the order they appear is equally valid, and so is any mix that suits the tools. These three lookups are independent and read-only, the kind usually safe to run together.

Two tools are stricter. When Claude batches several member calls of the computer use tool or the browser use tool in one turn, those must run sequentially, in order, stopping at the first failure.